**Q: Our bot is in the `steward:` block of `.claude/skills/steward/SKILL.md`, and the repo is on Manual because we like starting PR Steward by hand. It won't start on the bot's pull requests. What needs to change?**

The **Manual** value is the cause. For a listed bot on github.com, ask an Owner of your Claude organization to set the repository's **Steward** setting to **On**. Then comment `@claude steward` on the bot's pull request from an account with write access.

Weigh one side effect before you ask. Setting **Steward** to **On** also starts Claude Code's PR Steward on people's eligible pull requests in that repository, so the change reaches beyond the bot. Your team would no longer be starting it only by hand.